**Full view first, closer look second**

Seeing a whole chart or document reveals where the hard-to-read parts are, even when those parts cannot yet be made out. A model in that position can pick the spots worth enlarging and examine them again at higher magnification. No crop regions have to be fixed in advance, since both the timing and the location of each call are Claude's choice. This model-directed design is the final step of the zoom-tool pattern published in the Claude Cookbook on November 22, 2025.